**Q: Shouldn't an invention triage tool lean toward declining borderline cases, to save on search costs?**

The `invention-intake` skill in Anthropic's ip-legal plugin (anthropics/claude-for-legal) takes the opposite view. It calls under-flagging an invention that should have been filed a "one-way door," meaning a mistake that cannot be undone, for three reasons: the one-year US bar runs, foreign rights are lost at first public disclosure, and a competitor may file first. Over-flagging, by the skill's account, costs only a prior-art search that comes back empty. Because the second error is recoverable and the first is not, the skill's instruction to Claude is "Stay on the two-way door side."